**Why a Mac runs agent commands in Bash 3.2**

Installing a recent Bash through Homebrew does not change which shell executes an agent's commands on macOS: the bash tool uses `/bin/bash`, the system Bash 3.2. That precise path is required on any host, whether macOS or Linux, and outbound HTTPS is the only network access the process needs. A Mac must also be prepared first if sessions will use memory stores. These conditions belong to the `ant` CLI worker for Claude Managed Agents self-hosted sandboxes, which are in beta.